Every file in Sunita's scientific simulation code has now been translated, and nothing is left waiting. She does not yet know whether the result builds, starts or behaves like the original.

Three steps remain in the `code-migration` skill from Anthropic's Claude Code Migration Kit, and they begin once the translation queue is empty.

Step 4, compile, runs through `prompts/05-survey-build.md`. Its sequence is a survey build, then a machine queue, then fixers that work without compiler access. Claude skips this step entirely if Step 4 dissolved into Step 3 (translate), which happens when the target language's typecheck is cheap.

Step 5 runs the code, with hello world and smoke checks.

Step 6 matches behavior, either by burning down the inherited test suite or by using a parity referee against the old code.